A contributor who wants a message kept outside the claude-code-playground contributor agreement can conspicuously mark it, or otherwise designate it in writing, as "Not a Contribution." Without that label, electronic, verbal and written communications to Anthropic, PBC or its representatives fall within the definition, including those on mailing lists, source code control systems and issue trackers run by or for the Company for discussing and improving its products (the "Work"). This is how version 2.2 of the Individual Contributor License Agreement defines the word "submitted".